**`Sandbox unavailable: bwrap cannot create unprivileged user namespaces`**

This error stops `claude-science serve` on Linux when the kernel or an AppArmor profile blocks the sandbox from creating user namespaces. It comes from the Claude Science desktop app, which has closed now that Claude Science is in Claude. The rest of the message names the settings to check on Ubuntu, Debian and other distributions. Changing those settings takes administrator (`sudo`) access.